**Claude Fable 5.1 in the Claude apps seems to be working from some standing instructions. Has Anthropic put those anywhere public?**

It has. The standing instructions you mean are the system prompt, and the one that Claude Fable 5.1 runs with on claude.ai and in the Claude apps is posted in the release notes of the Claude Platform docs. The address is:

https://platform.claude.com/docs/en/release-notes/system-prompts/claude-fable-5-1

The last part of that URL, `claude-fable-5-1`, matches the model's ID on the Claude API, which makes the address easy to remember. Keep the scope in mind as you read: the published text is the prompt used for Claude Fable 5.1 on claude.ai and the Claude apps.